`uv run` is the prefix that contributors to anthropic-sdk-python, the repository of the Anthropic SDK for Python, put before a command once they have set up the development environment with the `uv` dependency manager. A script then runs as `uv run python script.py`. The prefix can be omitted after the virtual environment has been activated by hand:

```sh
$ source .venv/bin/activate
$ python script.py
```